`{"type": "disabled"}` is the value of `async_tools` that a Claude Managed Agents session gets when the create request omits the field. In that default mode the session has no async tools, so after the agent makes tool calls it does nothing else until they have results. `null` is not an accepted substitute for the disabled value: a request that sends `async_tools` as `null` fails with a 400.